**Design note: token measurement and cache placement for a Java assistant on the Claude API**

Our assistant uses the Claude Java SDK with `claude-opus-5-6`, custom tools and reference documents. This note records how it measures input and where it can place prompt cache markers.

*Measuring input.* To learn how many input tokens a message uses, we call `countTokens` on `client.messages()` with a `MessageCountTokensParams`, imported from `com.anthropic.models.messages`. The count comes back from `.inputTokens()` as a `long`:

```java
long tokens = client.messages().countTokens(
    MessageCountTokensParams.builder()
        .model("claude-opus-5-6")
        .addUserMessage("Hello")
        .build()
).inputTokens();
```

*Placing markers.* A cache marker is a `CacheControlEphemeral`. Individual `TextBlockParam` blocks accept one, and two other builders expose `.cacheControl(CacheControlEphemeral)` as well: `Tool.builder()` for a tool definition, and `MessageCreateParams.Builder` at the top level of the request.

*Choosing a lifetime.* The marker's TTL, or time to live, need not be set. Where we want to state it, we pick `CacheControlEphemeral.Ttl.TTL_5M` or `CacheControlEphemeral.Ttl.TTL_1H`:

```java
CacheControlEphemeral marker = CacheControlEphemeral.builder()
    .ttl(CacheControlEphemeral.Ttl.TTL_5M)
    .build();
```

*Referencing documents.* Our reference material lives in the Files API, so document blocks point to it by id with `DocumentBlockParam.builder().fileSource(id).build()`.

*Checking results.* Each response's `usage().cacheCreationInputTokens()` and `usage().cacheReadInputTokens()` are logged so that we can verify cache hits.